**Q: I've administered Claude for our company for a while and my time is tight. Before I watch Anthropic's webinar on the Chat and Cowork merger, what practical topics does it actually get into?**

"Unified Claude: What it means for admins" lists several topics that bear directly on admin work. One is how unified Claude, the combined Chat and Cowork experience, simplifies governance for admins. Another is how to run a security review for the unified Claude experience. The webinar also covers the rollout timeline, along with what admins can do now to prepare for it. Alongside those admin subjects, it addresses why unified Claude makes it easier for end users to use Claude for work.